Whether an employee with a standard seat on a seat-based Claude Enterprise plan can work with Fable depends on an organization-level choice: usage credits have to be enabled. Those credits pay for usage that goes beyond what the plan includes, and they are needed here because the seat's usage limits do not cover the models at all. This condition holds for each of Claude Fable 5.2, Claude Fable 5.1, and Claude Fable 5.